**Q: My Claude API app mixes `web_search` with a couple of my own functions. I've been treating server tool results as always arriving directly, with nothing for me to handle. Is that safe?**

Not in every case. The general rule is right: server tools such as `web_search` run on Anthropic's infrastructure, and you see their results directly without handling execution. There is one exception, and your setup can trigger it. A single Claude response may call several tools at once, which is known as parallel tool use. When Claude calls a server tool in the same group of parallel calls as one of your client tools (the functions your application runs), the direct-results rule doesn't apply. An app that offers both kinds of tool shouldn't assume the rule holds for such a mixed group.